An events coordinator is planning a multilingual industry conference hosted through Zoom on the association's website. Attendees will arrive on laptops, iPads and Android phones, and he wants a list of what he can promise everyone regardless of device.

The browser support reference in the Zoom plugin for Claude, a partner-built plugin in the anthropics/knowledge-work-plugins repository, marks a broad set of Zoom Meeting SDK for Web features as supported on Chrome, Firefox, Safari, Edge, iOS/iPadOS and Android alike. That set includes sending and receiving audio, PSTN (telephone) call in and call out, breakout rooms, the waiting room, in-meeting chat with file sending, cloud recording, closed captioning, live transcription, live translation, RTMP live streaming and webinar Q&A.

He builds the program around captions, translation, breakout sessions and audience questions, since none of these carries a footnoted condition in the matrix.